**What a policy sweep reads**

The `policy-monitor` skill belongs to the ai-governance-legal plugin in Anthropic's GitHub repository anthropics/claude-for-legal. Its sweep mode looks for policy drift, meaning the distance that opens between a company's written AI policy and the practices it has since approved. The skill directs Claude to four kinds of saved output: AI Impact Assessments (AIAs), triage results whose outcome was CONDITIONAL or APPROVED, vendor AI reviews that were signed or approved, and updates to the use case registry. The registry is the plugin's list of approved, conditional and never use cases.

Triage results are read for three items: the use case that was classified, the tier it was assigned and the conditions placed on it. Claude is then told to flag any new category of use case that the registry lacks, any newly approved practice that widens the policy's scope, and any condition that implies a policy commitment. A condition such as "must disclose to affected parties" raises the question of whether the policy says the company does this.

Vendor AI reviews are read for the vendor that was added, the data use terms agreed to, and any accepted AI-specific provisions that depart from the standard positions recorded in the plugin's CLAUDE.md configuration file. Two things get flagged: a vendor whose data use terms the policy ought to reference, and an approved deviation from a standard position that the policy implies the company still holds.

Registry updates cover a route that bypasses assessment. When entries have been added straight to the registry since the last sweep, without an AIA behind them, Claude is to check whether the AI policy reflects those approved categories.